Some tools only become useful partway through a job: a lookup tool may matter in the early turns and a booking tool in the later ones. The beta tool runner in Anthropic's Go SDK for the Claude API supports changing tools while a run is in progress, through `AddTools(tool)` and `RemoveTools(tool)`. Both methods require `anthropic.AnthropicBetaInlineTools2026_09_15` to be listed in `Betas`.